**Automox plugin in the Claude marketplace**

The Automox plugin listed in the Claude marketplace is the official Automox MCP (Model Context Protocol) server, packaged as a Claude Desktop Extension. It connects Claude to a user's Automox environment. Once connected, the user can talk to the Automox console in natural language to manage devices, patches and policies. The listing's tagline reads: "Talk to your Automox console in natural language. Manage devices, patches, and policies."